**How many token endpoints and gateways a Claude Tag organization can register**

Five is the combined maximum. An organization with three gateways and two authorization server token endpoints registered on Claude Tag's **Federated agent access** page has no room for another of either kind, because OAuth 2.0 token endpoints are counted together with gateways. This cap is the limit of 5 registered gateways, and it applies to the organization. An admin planning a new authorization server connection therefore needs a free place under that limit before connecting it.